**What's the `apiKey:` argument on the Anthropic PHP client for, if credentials come from the environment anyway?**

It covers the exception: the times when you must inject one specific key instead of letting the client find its own.

```php
use Anthropic\Client;

$client = new Client(apiKey: 'your-api-key');
```

The string `'your-api-key'` is a placeholder, and a real key shouldn't be hardcoded in its place. Supply the value at runtime. When you have no need for a particular key, whether for Claude Managed Agents or local experiments, use plain `new Client()`, which resolves `ANTHROPIC_API_KEY`, `ANTHROPIC_AUTH_TOKEN` or an `ant auth login` profile.